`scraper.namespace`, written in full as `server.telemetry.prometheus.scraper.namespace`, keeps Prometheus scraping port 9464 after the egress gateway (`cma-egress`) is enabled for self-hosted Claude Managed Agents on Kubernetes. The server chart's upgrade adds a network policy that closes this metrics port, so set the value in `cma-server-values.yaml` to the namespace where Prometheus runs. One case is different: with `egressGateway.ownAPIPortPolicy: true`, leave `scraper.namespace` unset and allow the scraper on port 9464 through your own policies.